**Q: Where do the metrics and the audit log from a Claude apps gateway actually end up? Does Anthropic get a copy?**

The gateway never sends either one to Anthropic. Telemetry consists of OTLP (OpenTelemetry Protocol) metrics, plus logs and traces if you opt in to them. It flows from the Claude Code CLI through the Claude apps gateway to your own collector. The audit log takes a different path: the gateway writes it to stderr, and it goes from there to your log aggregator. One separate point concerns the developer's CLI rather than the gateway. Before the first sign-in, the CLI still sends startup events to Anthropic, unless you deliver `DISABLE_TELEMETRY` in client-side managed settings.